A sandboxed command can be kept from reading a secret while the secret still reaches chosen hosts. Anthropic Sandbox Runtime (srt) does this by showing the command a sentinel (a placeholder) and letting its proxy swap the real value in on outgoing traffic to the hosts in the entry's `injectHosts`, which falls back to `network.allowedDomains` when unset. That behaviour is `mode: "mask"`, whereas `mode: "deny"` simply withholds the value. Both belong to the `credentials` option, which lists environment variables under `credentials.envVars` and files under `credentials.files`.